Which AWS account will hold your bucket? Settle that while connecting storage for the Enterprise Frontier Safeguards beta on Claude Platform on AWS, because the Claude Console starts from the account you used at sign-up. A team that keeps its storage in a second AWS account has to overwrite that prefilled value with the second account's ID. The field to edit is **AWS account ID**, found in the **Connect storage** dialog.